Someone who opens an agent's summary at the end of a long run generally lacks the tool calls and files that produced it. Good prose alone does not close that gap, even though early testers placed Claude Fable 5.2's writing ahead of Claude Fable 5.1's and on a similar level of clarity to Claude Opus 5.5's. What such a reader needs from Claude Fable 5.2 is a final report that makes sense on its own.